The AI Fluency Framework, which is the subject of Claude Academy's course on teaching AI Fluency, has four competencies: Delegation, Description, Discernment and Diligence. The Framework describes what happens when people work with AI and also guides them toward better practices. An educator can teach the competencies in that order, move flexibly between them, or go deep on just one.